**Empty workspace fields on an archived rule**

When a federation rule in the Claude API has been archived, its `workspace_id` and `workspace_ids` fields no longer say which workspaces it targeted, because both are emptied. An administrator who wants a record of those values should note them before archiving the rule. The emptying is expected behavior: clearing a rule's workspace targeting is one of the effects of the Archive Federation Rule endpoint, `POST /v1/organizations/federation_rules/{federation_rule_id}/archive`.